A project manager at an architecture firm wants to invite forty designers to Claude Enterprise on Monday and "sort out the record-keeping next quarter." The schedule looks tidy, but it leaves a hole.

In a Claude Enterprise rollout, visibility should be in place before members get access. Visibility means the Compliance API, which records conversation content and audit log events; OpenTelemetry, which reports how the surfaces are running; and retention, which sets how long content is kept. The stretch between first access and the day recording is turned on has no content record behind it, and after-the-fact questions can be answered only from records that were already being kept. The manager therefore reorders the plan: the Primary Owner enables the Compliance API first, and the designers' invitations go out afterward.